A game studio's bulk playtest-feedback sorter should tell the producer either "out of funds" or "paused by you". The pause event looks identical in both cases.

In Claude Managed Agents (beta), `workflow_run.status_idle` reports that a workflow run (the multi-thread job started under dynamic workflows) is idle, without naming the budget or an interrupt as the cause. The reason has to come from the session.

Start with the session's `stop_reason`: `budget_reached` means the budget is responsible. That check falls short when the session reports `requires_action` because a call is waiting on your client. Two alternatives apply then:

- Look for a `session.thread_status_idle` event whose `stop_reason` is `budget_reached`, from any of the session's threads.
- Compare the session's `usage.list_cost` with its budget. The budget amount is in cents, so "500" means $5.